**Where the numbers in the statistics part of a drafted protocol come from**

The sample size figures in a protocol's Statistical Considerations (Section 9, about 600 lines) come from a calculation that was run and saved beforehand. Claude draws on the stored results across all of Section 9 and must carry the exact values into Section 9.2, Sample Size Determination. Under the Step 4 subskill of the clinical-trial-protocol skill in Anthropic's anthropics/life-sciences repository, those results are kept at this path:

```
waypoints/02_sample_size_calculation.json
```